I understood that malformed tool input should always be answered with an `is_error` result. My tool runner loop crashed on bad JSON, so how do I send one from the catch block?

You can't in that case, and "always" overstates the rule. An error `tool_result` answers a specific call through its `tool_use_id`. When the Claude SDK raises a parse error on eagerly streamed input (`eager_input_streaming: true`) before the `tool_use` block has completed, there is no `tool_use_id` to answer. That happens with the Python stream and with either tool runner (beta), Python or TypeScript. Re-issue the request instead, cap the retries, and rethrow typed API errors such as `RateLimitError`.

The error-result route is for clients still holding the block: a manual loop after `finalMessage()` or `get_final_message()`, or raw SSE.